Guessing from character counts is how a subtitle-localization service estimated the tokens involved in reviewing its agent's output. The platform reports real counts.

With Claude Managed Agents (beta, `managed-agents-2026-04-01`), an outcome is a task that a separate grader scores against a rubric. Every `span.outcome_evaluation_end` event, sent when the grader finishes one iteration, includes a `usage` object with four token counts: `input_tokens`, `output_tokens`, `cache_creation_input_tokens` and `cache_read_input_tokens`.

```json
"usage": { "input_tokens": 2400, "output_tokens": 350, "cache_creation_input_tokens": 0, "cache_read_input_tokens": 1800 }
```

A running tally in Python, over parsed events:

```python
from collections import Counter

totals = Counter()

def add_usage(event: dict):
    if event["type"] == "span.outcome_evaluation_end":
        totals.update(event["usage"])
```

To turn the totals into cost, note that the price of a cache read differs by model, so no single figure applies to all of them.